Namespace authentication is the MCP Registry's way of ensuring that Model Context Protocol (MCP) servers come from the sources they claim. Server names use a reverse DNS format, such as `io.github.username/server` or `com.example/server`, which ties each name to a verified GitHub account or domain. As a result, only the legitimate owner of that account or domain can publish servers under the matching namespace. The registry is currently in preview.